Gaps in a catalog can make products invisible to shoppers and AI agents, according to Merchkit's Claude marketplace listing, which says Claude can fill those gaps. The capability appears under the heading "Enrich at scale," and it covers both creating and updating products and attribute values. With the Merchkit plugin for Claude, those changes can be made individually or in bulk.